**Our developers have had Claude Code for a while now. I assumed Anthropic's "From Claude Code to an AI-native SDLC" webinar was meant for teams that haven't adopted it yet, so there'd be nothing in it for us. Is that right?**

No, the webinar is addressed to organizations like yours. Its premise is that engineers already use Claude Code, yet "faster code still waits on review queues, change boards and release windows." Those three waits are the problem that the on-demand session starts from. Anthropic's Applied AI team then describes the path it follows with enterprise engineering organizations toward an AI-native software development lifecycle (SDLC), running in the organization's own environment and under its own controls.